On Sunday evening, Luis, who coordinates crews for a roofing firm, wants to know what next week looks like: which crews are booked, when materials arrive, and what happened on a job that stalled on Friday.

The Trussi AI plugin for Claude can show calendar, labor and delivery schedules from the Trussi roofing CRM for any single day or for a date range, so Luis can ask about Monday alone or the whole week. It can also read activity timelines, both for a project and for an individual user, so he can look at what was recorded on the stalled job. If Luis has saved reports in Trussi, the plugin can run them from the chat. Among its listed tools are `trussi_list_calendar_events`, `trussi_list_project_activity` and `trussi_get_activity`.